Before letting her staff use a browser agent, a clinic scheduling supervisor wants the failure rate with every protection switched on. Anthropic gave these numbers for Claude in Chrome on August 26, 2026, from its current prompt injection evaluation, which uses attacks sourced by professional red-teamers. The models ran with probes, which scan web content for hidden malicious instructions, and with the safety classifier, which checks actions against the user's request. In that setup, no attacks succeeded against Claude Sonnet 5, Claude Opus 5 or Claude Mythos 5. Against Claude Fable 5, the attack success rate was 0.3%. Anthropic said it had manually verified that all successful breaks were in low-severity scenarios and that it was working to mitigate them.